**The four questions of a nonconformance report**

Anthropic's Claude for Manufacturing plugin, kept in the anthropics/claude-plugins-official GitHub repository, includes a skill named ncr-writeup. Its job is to write the nonconformance report, or NCR. The skill defines an NCR as the formal record that something did not meet its requirement. The author is whoever found the problem: an inspector, an operator, or the person in whose inbox a customer complaint lands.

According to the skill, an NCR has to answer four questions, and the order is fixed because each answer depends on the previous one.

1. **What was found.** This is the observed condition, measured where possible. The skill's illustration is "Hole diameter 0.512 in" in place of "hole too big."
2. **Against which requirement.** The requirement is cited to a document and to a locator inside it.
3. **How many parts.** The count is rarely just the one part that somebody found.
4. **Where they physically are.** The skill equates this question with containment.

The report that ncr-writeup produces follows the same outline. It records what was found and measured, and it names the specific requirement that was violated, with its document and locator. It states how many parts are actually suspect and explains why that scope was chosen rather than a narrower one. It then places every one of those parts physically, across all five locations that the skill covers. The plugin's README describes Claude for Manufacturing as a reference implementation that is not actively maintained or monitored and is provided as is, without warranty.